`compact-2026-09-04` is the Claude API beta for on-demand compaction. On models with preserved thinking, such as Claude Fable 5.1, where a `thinking` block stays valid only if the content sent before it is unchanged, this beta makes keep-tail compaction and background compaction append-only. Background compaction is the pattern in which a second request writes the summary while the session continues and the summary is swapped in later. Without the beta, neither pattern has an append-only client-side form.